Before trusting a ready-made merging function, Fatima, a computational biologist, wants to know what it does to her data ahead of training. In the sysVI reference of the scvi-tools skill (bio-research plugin, anthropics/knowledge-work-plugins), `integrate_cross_system` prepares data in a fixed order. It labels each dataset with its system name from the input dictionary, concatenates the datasets with `sc.concat`, keeps only the genes common to all of them and copies counts into `adata.layers["counts"]`. It then selects highly variable genes (HVGs):

```python
adata.layers["counts"] = adata.X.copy()

sc.pp.highly_variable_genes(
    adata,
    n_top_genes=n_top_genes,
    flavor="seurat_v3",
    batch_key=system_key,
    layer="counts"
)
adata = adata[:, adata.var["highly_variable"]].copy()
```

Setting `batch_key=system_key` makes the selection take the system into account, and `layer="counts"` points it at the stored counts. Since that layer is copied from `adata.X`, Fatima's matrices should hold raw counts there.